`Anthropic-Allowed-Tenant-Ids`, the allowlist header for Claude for Government tenant restrictions, has a name that is not case-sensitive, so a network appliance may send it in any casing. Its value is one or more tenant IDs separated by commas, and whitespace around each ID is ignored. The UUID inside each ID must still be lowercase. A header allowing two tenants reads:

```text
Anthropic-Allowed-Tenant-Ids: umb_00000000-0000-4000-8000-000000000000, umb_11111111-1111-4111-8111-111111111111
```